**When a feature isn't offered to an organization**

A request to the Claude API's beta Organization API may involve a feature that the calling organization is not offered. The response then has HTTP status 400, and its `message` field takes one of two forms: it names the kind of organization, or it names none and directs the reader to contact the organization's Anthropic account team. The error code that marks this situation is `organization_not_eligible`.